Adding calendar blocks around a ranked set of leads is the job of `/call-list`, triggered by the phrase "call list", and it is usually the next step Claude is told to suggest once leads have been scored. The suggestion follows a single line summarizing what the triage produced and includes the trigger phrase. This closing pattern, with the most relevant step offered first, belongs to the `lead-triage` skill of Anthropic's Small Business plugin.